Once a PHP application has stored a document with the Claude Files API, it can have `claude-opus-5-6` work on that document by reference. The user message gets two content blocks: one pointing to the stored file and one stating the request. The pointer is a `document` block whose source has type `file`, and the ID from the upload result goes in the source's `fileID` key, which must be written exactly that way in the Anthropic PHP SDK (0.43.0 or later for header-free Files API uploads).

```php
$content = [
    ['type' => 'document', 'source' => ['type' => 'file', 'fileID' => $file->id]],
    ['type' => 'text', 'text' => 'List the main points of this document.'],
];

$message = $client->messages->create(
    model: 'claude-opus-5-6',
    maxTokens: 1024,
    messages: [['role' => 'user', 'content' => $content]],
);
```